**Output reference: first start of an MCP tunnel on Docker Compose (Claude Enterprise)**

Each command below runs in the deployment directory, and each has an output that signals success.

**Connect token file.** The tunnel client authenticates to Anthropic with a connect token, which must be in `data/connect-token` before `docker compose up -d`. The file has mode `0400` and belongs to owner and group `65532`.

```bash
sudo ls -l data/connect-token
```

Right after you write the file, expect the current time and a nonzero size.

**Renewal test.** The proxy's server certificate is valid for 90 days. Unless you use your own server certificate, this command renews it once 30 days or less are left:

```bash
cd /path/to/mcp-tunnel && docker compose run --rm -T setup renew-cert --output=dir:/data --renew-before=720h
```

A new install is far from that threshold, so expect `server certificate not yet due for renewal; skipping`. That message is the normal result of the test.

**Connection.** With the stack running, filter the tunnel client's log:

```bash
docker compose logs tunnel-client | grep -E "relay authenticated|at capacity"
```

| Line | Expected | Meaning |
| --- | --- | --- |
| `relay authenticated` | Present, with your route names listed | Anthropic accepted the connect token |
| `at capacity` | Absent | If it appears, troubleshoot with the tunnel check procedure |

None of these outputs confirms the tunnel domain or the certificate. The only proof of both is a real tool call, in which a member of the organization asks Claude to use a tool of the connector.